**Q: Our organization is CVP-approved and has two customer-facing offerings. I figured I'd file one form now and fix the details later. OK?**

Both parts of that plan fail. An external-use application for Anthropic's Cyber Verification Program (CVP) can't be edited or withdrawn after submission, and each managed service or constrained product needs its own application. As an Owner or Primary Owner of the approved Claude account, or an Admin of the approved Claude Console account:

1. Review the Anthropic Cyber Defender Program Requirements for your offering and access tier.
2. Open Cyber Productization in the Verification Portal.
3. Select "Register an offering."
4. Complete the form, confirm the terms, accept the Anthropic Cyber Defender Partner Addendum, and submit.

Then repeat those steps for the second offering.